**Four ways the Omega Point connector for Claude explains results: a comparison**

Omega Point is an investment analytics platform with a connector for Claude. Four of the connector's capabilities address what is driving an outcome, and each breaks the answer down differently.

| Capability | What it examines | What it uses or breaks results into |
|---|---|---|
| Intraday positioning | Exposures and drivers of P&L (profit and loss) | The latest intraday update |
| Performance and risk attribution | Return and risk | Factor, sector, theme, macro and crowding |
| Brinson attribution | Results versus a benchmark | Allocation, selection and currency effects |
| Stock move explainer | Why one name moved, today or over a window | Factor decomposition plus live news |

The two forms of attribution are the easiest to confuse. Performance and risk attribution decomposes both return and risk along five dimensions, and it covers long-only, long/short and market-neutral portfolios. Brinson attribution is defined against a benchmark and measures three effects, namely allocation, selection and currency.

Intraday positioning is distinguished by its timing, since it explores exposures and P&L drivers from the most recent intraday update. The stock move explainer is distinguished by its scope, because it concerns a single name. It combines a factor decomposition of the move with live news, and the period can be the current day or a window of time.